**A friend told me Anthropic claims you can now get from idea to product in days. Did it really say that?**

Yes. "The founder's playbook: Building an AI-native startup" states that the timeline from "I have an idea" to "I have a product" is now measured in days, not months. The claim comes in its discussion of agentic coding, where a founder describes the product in plain language and directs AI to generate, test, debug and refactor the code. Anthropic pairs the timeline with a change in responsibilities: the founder's role centers on what to build and why, while AI handles the actual construction of real infrastructure that is ready for real users.